**Why more clicks are refused and more commands are reviewed in Claude Code**

If Claude Code on macOS refuses more clicks than it used to, or treats some apps as view only, the cause may be the newer safety rules that computer use received on December 3, 2026. A wider review of Bash and PowerShell commands dates from the same day and belongs to auto mode. Both changes shipped in version 2.1.336.